**Workload authorization grants in Claude Managed Agents: an overview**

An agent that calls a third-party MCP server needs an access token. Workload authorization grants let an agent in Claude Managed Agents obtain that token under its own identity. The grant is a short-lived JSON Web Token (JWT) that names the agent and the organization it belongs to. Anthropic delivers the JWT to the token endpoint of the OAuth authorization server that protects the MCP server. That server verifies the grant and answers with an access token.

The format is based on a draft specification, the Workload Authorization Grant draft, published on the IETF datatracker as `draft-carleton-workload-authz-grant`. The feature is in beta on the Claude API, under the beta header `managed-agents-2026-04-01`. It is available by request, and a team that wants to test its server fills in the form at https://claude.com/form/workload-authorization-grants.

Two issuer URLs take part in the exchange, and they play different roles:

- The *customer issuer* is an Anthropic URL. It identifies a customer, meaning the organization that runs the agents.
- *Your server's issuer* is the URL that identifies the authorization server you operate.

These grants are specific to Claude Managed Agents. Claude Tag issues tokens in another format, and those tokens fail the checks that apply to workload authorization grants. A team that wants to accept them follows the separate Claude Tag guide, "Connect an authorization server".

On data retention, Claude Managed Agents is not eligible for zero data retention (ZDR). The one exception is self-hosted Managed Agents under Legacy ZDR. Sessions are stateful resources, so their transcripts remain until you delete them.